A game studio's internal access tool changes staff roles in Claude Enterprise (claude.ai). Most updates succeed, but promoting a producer to owner fails with a 400, and so does demoting an existing owner.

Both failures are expected from the Claude Enterprise Admin API. The role-update endpoint, `POST /v1/organizations/users/{user_id}`, can assign only `user` or `managed`. The administrative roles are `owner`, `membership_admin`, and `primary_owner`. Assigning one of them returns 400, as does changing a member who already holds one. These roles are handled in claude.ai organization settings, so the tool should skip such members and direct the administrator there.

A separate cause produces the same status. If the organization's identity provider manages roles, through advanced SSO or advanced SCIM provisioning, role updates return 400. Should the studio adopt that setup, updates for ordinary members would fail too.